A Zoom Cobrowse SDK session, in which a support agent views a customer's browser live, survives two common interruptions. Multi-tab persistence keeps it going when the customer opens new tabs. Auto-reconnection recovers it after a page refresh, within a 2-minute window, and third-party cookies must be enabled for that refresh reconnection. The SDK also emits real-time events for session state changes. These features are listed in the zoom-cobrowse-sdk skill of the partner-built Zoom plugin.